Shutting the backend down too early could pull the browser away from a call that is still using it. A custom driver for Claude's browser toolset (beta, in Anthropic's Python and TypeScript SDKs) avoids that by ordering its cleanup: the base class finishes first, and the browser automation backend is closed afterward. The TypeScript statements are:

```typescript
await super.close();
if (!this.backend.closed) {
  await this.backend.close();
}
```

The `closed` check skips a backend that is already shut. These lines form the driver's override of the `close` method inherited from `BetaAbstractBrowserToolset20260801`.